Before a populated pitch deck template goes to the user, Claude is told to confirm that the figures are right, that content has been mapped into the template, that formatting is clean and that the template's style was followed. These checks are grouped as Data Accuracy, Content Mapping, Formatting and Template Compliance, followed by a Final Step. Together they make up the Final Quality Checklist of the pitch-deck skill in the Pitch Agent plugin of Anthropic's anthropics/financial-services repository.